A freelancer's server refuses requests from clients that haven't declared a needed feature, and she names the missing feature only in the human-readable text. A client author complains that he has to search that sentence to learn what his app should add.

In the Model Context Protocol (MCP) specification version 2026-07-28, `MissingRequiredClientCapabilityError` (code -32021) has a structured place for this. Its `error` object must include `data` of the shape `{ requiredCapabilities: ClientCapabilities }`, which states the capabilities the request requires. For a server that needs the `elicitation` capability, the full response is:

```json
{
  "jsonrpc": "2.0",
  "id": 1,
  "error": {
    "code": -32021,
    "message": "Server requires the elicitation capability for this request",
    "data": {
      "requiredCapabilities": {
        "elicitation": {}
      }
    }
  }
}
```

The client author can then read `requiredCapabilities` directly. Over HTTP, this response MUST carry status `400 Bad Request`.